Partners testing against a lab vendor's sandbox complain that when a submission has two things wrong, they fix one, resubmit, and only then hear about the other. The vendor's API lead wants a single reply that lists every problem and names each field.

A FHIR OperationOutcome, the resource used for error responses, can do that. The resource examples reference in the `fhir-developer` skill of Anthropic's experimental Claude for Healthcare plugin shows multiple problems reported as separate entries in the `issue` array. Each entry names the offending element in an `expression` array. In the sample, an Observation lacks both `status` and `code`, so two issues with code `required` come back together:

```json
{
  "resourceType": "OperationOutcome",
  "issue": [
    {"severity": "error", "code": "required", "diagnostics": "Observation.status is required", "expression": ["Observation.status"]},
    {"severity": "error", "code": "required", "diagnostics": "Observation.code is required", "expression": ["Observation.code"]}
  ]
}
```